The backend of a wedding-planning app drafts seating-chart notes with a hand-written HTTP client. Its author is pointing that client at Claude Platform on AWS, the Anthropic-operated Claude API that is accessed through an AWS account. She has authentication sorted out but wonders how each call says which part of her company's setup it belongs to.

The answer is the workspace. Inference requests and resource requests on Claude Platform on AWS target a workspace, and the call identifies it by ID in the `anthropic-workspace-id` header. The ID has a tagged format: the prefix `wrkspc_`, then an alphanumeric identifier. Her client adds a line like this one, with her own workspace's ID as the value:

```text
anthropic-workspace-id: wrkspc_01AbCdEf23GhIj
```

The Admin API endpoints for managing workspaces are an exception, since they don't require this header.